A prompt of exactly 100,000 tokens still gets the lower rates on Claude Haiku 5.5: $0.10 USD per million input tokens and $0.50 USD per million output tokens. A 108,000-token prompt is past the line, so both rates are five times higher, at $0.50 USD for input and $2.50 USD for output. Those higher rates are called long-prompt prices. The Claude API feature for checking where a document falls is token counting, run with `claude-haiku-5-5` as the model.